`review-cases/`, `review-notices/`, `transcripts/flagged/` and `review-responses/` are the four prefixes of an Amazon S3 Case bucket in Enterprise Frontier Safeguards (beta). A Safety Case is Anthropic's request to investigate a set of messages.

- `review-cases/` holds one file per Safety Case, read by triage and reviewers.
- `review-notices/` holds each Safety Notice that Anthropic writes as a file, read by triage and reviewers.
- `transcripts/flagged/` holds a Transcript of each message in a case, read by reviewers.
- `review-responses/` holds your response file for each case, written by reviewers.